A corporate caterer drafts a wish list for new clients: eight requirements, one of them being that the company treats its staff well. He expects a precise search.

The lead-finder skill in Anthropic's Small Business plugin would trim that list. Its guide to the Ideal Customer Profile, the description used to find customers resembling a business's best ones, names two exclusions that apply here. The first is anything the owner can't act on: "Companies with strong internal culture" is not a targeting criterion. The second is more than five criteria, because every additional filter shrinks the result set geometrically. In the guide's words, "Five is usually enough to find look-alikes; eight finds nobody." The caterer would drop the culture item and keep at most five usable criteria, such as industry, size band or geography.